Sentry's webhook signature is computed over the exact bytes it sent, so a proxy that re-serializes the body breaks verification, as does a `SENTRY_CLIENT_SECRET` taken from another integration. Either mistake yields a 401. A response of `{"ignored": true}` is different: it is expected for events other than `issue` / `created`, and it also appears when the issue's project slug differs from `SENTRY_PROJECT`, which makes the slug worth checking. Both responses come from the webhook in Anthropic's Sentry autofix quickstart, which starts Claude Managed Agents sessions for new issues.